**After dropping `between_tools`, is 4096 still a sensible `max_tokens`?**

*Our support bot ran on Claude Sonnet 5.5 with this body. For Claude Opus 5.6 I planned to delete the `thinking` line and leave the rest alone. Good enough?*

```json
{
  "model": "claude-sonnet-5-5",
  "max_tokens": 4096,
  "thinking": { "type": "between_tools" },
  "messages": [{ "role": "user", "content": "..." }]
}
```

Deleting that line stops the 400 error, but two more edits belong in the migration. `between_tools` turned off up-front thinking on Claude Sonnet 5.5, while Claude Opus 5.6 always thinks, and thinking tokens count toward `max_tokens`. Raise that limit so thinking has room. Then, wherever you want less thinking, pick a lower effort level, the setting that controls how much the model thinks:

```json
{
  "model": "claude-opus-5-6",
  "max_tokens": 16000,
  "output_config": { "effort": "low" },
  "messages": [{ "role": "user", "content": "..." }]
}
```